**`future_to_index` and `ThreadPoolExecutor`**

`future_to_index` is a Python dictionary in the Claude Cookbook guide "Classification with Claude" (May 19, 2024). It maps each future, the handle for a submitted classifier call, to the position of its ticket in the input list `X`. A `concurrent.futures.ThreadPoolExecutor` runs up to `batch_size` calls concurrently. As `as_completed` yields each finished future, its result is written into the pre-sized `results` list at the original index, so predictions keep the order of the inputs.

```python
results = [None] * len(X)
with concurrent.futures.ThreadPoolExecutor(max_workers=batch_size) as executor:
    future_to_index = {executor.submit(classifier, x): i for i, x in enumerate(X)}
    for future in concurrent.futures.as_completed(future_to_index):
        index = future_to_index[future]
        predicted_label = future.result()
        results[index] = predicted_label
```